Two engineers on a plant-disease identification app disagree. One wrote a script that compares each outgoing request with the previous one, and it reports three changes. The other doubts that those three are the whole story, since leaf photos are sent by URL.

On Claude Haiku 5.5, preserved thinking binds each `thinking` block to the conversation before it, and the Claude API's response is the only ground truth for whether a block survived. A client-side diff errs in both directions. It can miss what it cannot see, such as media bytes behind a URL or an edit in a part of the request that the capture left out. It can also flag changes that the API tolerates.

To settle it, they replay a test slice with the beta header `thinking-binding-controls-2026-08-01` and `prefix_mismatch_behavior` set to `"drop_block"`, then read `input_transformations` in each response.